**New to this: where do I put the hook that captures Claude's replies when testing a self-hosted Claude Code runner?**

It goes in `~/.claude/` on the runner host. In a Claude Code self-hosted environment (public beta on Team and Enterprise plans), the runner seeds that directory into every session, so a hook placed there reaches the sessions you test.

The capture hook is a Stop hook, which runs when Claude finishes a turn, and it has two parts:

* The settings block that registers it is merged into `~/.claude/settings.json`.
* The script is saved as `~/.claude/hooks/e2e-stop-hook-capture.sh` and made executable.

Put both in place before starting the runner, since it snapshots `~/.claude/` once at startup, and install them only on runners that serve your test environment.